**Four assumptions that fail on Claude Opus 5.6**

Teams moving Messages API code to Claude Opus 5.6 can carry over beliefs from their current model. Three of the four below concern the prefix check: when a request returns a thinking block, the API confirms that the `system` prompt, `tools`, and messages ahead of that block haven't changed.

*"We rewrite old turns today and nothing complains."* Silence on the current model proves little. Claude Opus 5, 4.8, 4.7, 4.6, 4.5, 4.1, and Claude Sonnet 5 skip the check entirely. Claude Opus 5.5 and Claude Sonnet 5.5 might accept a request that Claude Opus 5.6 refuses, by default, with a "bound to a different conversation" 400 error.

*"Our batch jobs came back clean, so the history is fine."* A Message Batches item that fails the check reports no error by default. The API can discard the failing thinking blocks instead.

*"Only thinking produced after the switch is checked."* That depends on where the conversation began. For one coming from Claude Opus 5.5, Claude Sonnet 5.5, or Claude Sonnet 5.6, blocks written before the switch are checked too. For one coming from Claude Opus 5, 4.8, 4.7, 4.6, 4.5, 4.1, or Claude Sonnet 5, an edit can fail only when the history already includes blocks from a model with preserved thinking, Claude Opus 5.6 being one.

*"Naming a tool in the prompt means it gets called."* With `tool_choice` type `auto`, Claude Opus 5.6 might answer without the tool. The code that reads the response needs a path for the case where no `tool_use` block is present. Tools marked strict add two more jobs: handle output that fails the schema, and strip nonstandard keywords from the schema.